**InfiniteWatch MCP: an overview**

InfiniteWatch MCP is a connector listed in the Claude marketplace. Its purpose, as the listing puts it, is to "Analyze customer interactions, identify trends, and uncover operational risks with InfiniteWatch in Claude." To do this it brings customer interaction data and operational context directly into Claude from three kinds of contact: voice calls, text conversations and web sessions.

The intended users are authorized members of five kinds of team: sales, customer support, QA (quality assurance), CX (customer experience) and operations. These teams work with the connector by asking questions in natural language, and they do so without leaving Claude.

The marketplace listing names eight things that such questions can accomplish. Some concern patterns across many interactions: uncovering top issues, analyzing trends, comparing channels and identifying operational risks. Others concern particular cases and people: finding supporting examples, evaluating agent performance and summarizing customer interactions. The remaining one is practical help, namely access to relevant how-to guidance.

These uses can build on one another. A customer support team might first ask which issues rank at the top, then request examples that support that finding, and then ask how the picture differs between voice calls and text conversations. According to the listing, all of that work takes place inside Claude.